Aisha has started attaching a design tool to her Claude account from the terminal, but she can't find her password for that tool. The terminal is sitting there waiting, and she doesn't know whether to interrupt it or how long she has.

She ran `claude mcp add --web`, the Claude Code command that adds a remote MCP server to a claude.ai account as a connector. It keeps checking claude.ai while she works and exits by itself once the connector is connected. Pressing Enter triggers a check immediately.

It waits for up to 10 minutes. If the password reset takes longer, Aisha completes the connection on claude.ai and runs the same command a second time.

The command needs a claude.ai login, plus v2.1.330 or later on Pro, Max, or Ultra, or v2.1.332 or later on Team or Enterprise.